A developer at an energy consultancy has been asked to note down what an AI assistant can call when it connects to India's government statistics. He wants the exact names for the team's internal guide.

The connection in question is the MoSPI MCP server, listed in the Claude marketplace, which links AI assistants to India's national datasets from the Ministry of Statistics and Programme Implementation (MoSPI). The listing shows four tools, each named as a numbered step:

```
step1_know_about_mospi_api
step2_get_indicators
step3_get_metadata
step4_get_data
```

The names carry their own numbering from one to four. The first refers to knowing about the MoSPI API, the second to getting indicators, the third to getting metadata, and the fourth to getting data. He copies all four into the guide exactly as written, with lowercase letters and underscores, keeping `step1_know_about_mospi_api` at the top and `step4_get_data` at the end.